**"The check didn't pass" (Claude Tag gateways)**

"The check didn't pass" is the message an admin can see while connecting a Claude Tag gateway, a service run between Claude and internal systems. It points to one of three causes. The gateway may not be reachable from the internet over HTTPS. Its root route may not answer an empty `POST` directly. Or its subject check, the test that a token belongs to your organization, may be missing or may reject the **Control subject**, the reserved test identity used for the connection check.